**IRSA role for Claude apps gateway on EKS**

IRSA, short for IAM Roles for Service Accounts, is how the AWS example of Claude apps gateway binds IAM permissions when the gateway runs on Amazon EKS. One IRSA role receives both policy documents written for the deployment: the Bedrock invoke policy (`bedrock-invoke.json`) and the Secrets Manager read policy (`secrets-read.json`). It takes the place of the two roles used on ECS, the task role `claude-gateway-task` and the execution role `claude-gateway-execution`.